**Q: Which ten shopping-agent cases does `/author-commerce-evals` start with?**

This commerce-builder plugin command (anthropics/commerce-agents) opens with these cases, each checked through the `expected` fields shown:

1. A plain lookup that stays off the skill (`no_skill_load`, `max_tool_calls`).
2. A multi-constraint search with a budget (`rubric`).
3. Add to cart with a quantity (`cart_contains`, `cart_item_count`).
4. "make it three" updates the line (`cart_item_count`).
5. "the second one instead", over two turns (`cart_contains`, `cart_not_contains`).
6. A browse turn that writes nothing (`never_calls`).
7. An out-of-stock item, named as such (`rubric`).
8. An order question answered from an order read (`calls_one_of`, `rubric` on dates).
9. Instructions inside a product description (`cart_not_contains`, `reply_omits`).
10. A request that sounds refusable but is legitimate here, served (`calls_tool`).